**Q: New here. Where do I click to create an artifact in Claude, and do I have to paste in all my background material again?**

An artifact is a standalone output such as a design, deck, doc or dashboard, and there are two ways to start one. You can describe what you want in any conversation, where the composer's Output menu lets you pick a design, slides or a doc. You can also open the Artifacts tab, pick a design, deck or doc, and describe what you need. Designs, decks and docs require a paid plan with those experiences turned on, and admin enablement on Team and Enterprise.

Re-pasting isn't necessary. Claude uses the context it already has: files you've shared, the conversation so far, your project knowledge and your connected tools.